# Line by line through the prompt that `tools` produces

Calling the Claude API with the `tools` parameter causes the API to assemble a special system prompt. Its purpose is to instruct the model, for example `claude-opus-5-6`, to use the specified tools and to supply the context those tools need. The template reads:

```text
In this environment you have access to a set of tools you can use to answer the user's question.
{{ FORMATTING INSTRUCTIONS }}
String and scalar parameters should be specified as is, while lists and objects should use JSON format. Note that spaces for string values are not stripped. The output is not expected to be valid XML and is parsed with regular expressions.
Here are the functions available in JSONSchema format:
{{ TOOL DEFINITIONS IN JSON SCHEMA }}
{{ USER SYSTEM PROMPT }}
{{ TOOL CONFIGURATION }}
```

**Lines 1–2** announce that tools exist and insert formatting instructions.

**Line 3** governs how parameter values are written. A string or scalar appears unchanged, whereas a list or object is expressed as JSON. The model is also told that spaces inside string values stay in place, and that regular expressions parse its output, which therefore isn't expected to be valid XML.

**Lines 4–5** introduce the developer's tool definitions. Each user-defined tool consists of a `name`, a `description` and an `input_schema`. The description is by far the most important factor in tool performance: the fuller the context it offers, the better Claude determines when and how to use the tool. Aim for no fewer than 3–4 sentences, and go longer for a complex tool.

**Line 6** holds any system prompt that the developer specified. It is one ingredient of the constructed prompt, positioned after the definitions.

**Line 7** closes the prompt with the tool configuration.